One on-chain payment to a contractor turns out to contain several movements: a network fee, a shuffle between the company's own wallets, and the actual payout. An operations manager at a design agency wonders which of them gets tied to the contractor's bill.

In TRES, such movements appear as sub-transactions of the transaction. The `tres-invoice-bill-matching` skill, in the TRES Finance plugin for Claude Code, tells Claude to pick the relevant one by skipping gas, skipping internal transfers, and preferring the sub-transaction that has the user's wallet on one side and an external counterparty on the other. Here that is the payout to the contractor.

Sometimes more than one sub-transaction qualifies, as with a swap that has multiple legs. In that case the skill has Claude present the qualifying sub-transactions and let the user pick one.